Priya runs developer tooling at a logistics company whose teams publish Claude Code plugin marketplaces in repositories under one GitHub organization. New repositories appear often, and she wants one rule that covers all of them instead of a list she keeps extending.

Claude Code's managed settings handle this. Version 2.1.223 (August 6, 2026) added owner wildcard entries, written `"owner/*"`, to two of them: `strictKnownMarketplaces` and `blockedMarketplaces`. A wildcard entry covers every marketplace repository under the named GitHub organization.

For an organization called `acme-freight`, Priya's entry is:

```
"acme-freight/*"
```

Placed in `strictKnownMarketplaces`, it allows all of that organization's marketplace repositories. To shut out a different organization entirely, she puts an entry of the same form in `blockedMarketplaces`.